The build-connector skill of Anthropic's Small Business plugin tells Claude to "say the cost out loud" before building a Zapier connection, since Zapier bills per task. Its sample wording, with illustrative figures, gives the owner both the expected daily volume and the pricing tier:

```
This works through Zapier. Roughly 40 tasks a day at your volume, which is
their USD 30 tier. Fine if that's worth it — worth knowing before we build.
```

The skill's reasoning is that an owner surprised by a monthly bill will blame the integration.